Each quarter, Daniela emails her design agency asking everyone to clear out old conversations, and few people do. She would like stale ones to disappear by themselves.

Claude Desktop on third-party (3P) offers automatic deletion of idle sessions. By default, chats, tasks, and Code sessions stay on the device until the user deletes them, except incognito chats. To delete them after a period without activity, Daniela sets `chatSessionRetentionDays`, `taskSessionRetentionDays`, or `codeSessionRetentionDays` to a number of days from 1 to 3650.

Each key covers one kind of session, and a kind left unset is kept until the user deletes it. Setting only `chatSessionRetentionDays` to 90 leaves tasks and Code sessions alone. On a Claude apps gateway, and before Claude Desktop 19.28495.0, she uses `coworkSessionRetentionDays`, the earlier name of `taskSessionRetentionDays`. Deleted sessions can't be recovered.